**We keep service ownership and health data in Port. If I add the Port IO plugin, can I just ask Claude in ordinary English who owns a service, without writing a query?**

You can, going by what the Port IO listing in the Claude marketplace describes. It says the plugin lets users query services, dependencies and ownership using natural language, so a plain question about who owns a service or what it depends on is the intended kind of use. The listing adds that the plugin can analyze scorecards and service health. Among its tools are list_entities and list_scorecards, along with search_port_knowledge_sources.